**"Your own server certificate" on Docker Compose: steps**

This Claude Enterprise MCP tunnel option gives the proxy a certificate that you issue:

1. Create a self-signed root certificate authority (CA) and save it as `ca.crt`.
2. Directly from it, issue `tls.crt` and `tls.key` naming `*.<your-tunnel-domain>` or each route's hostname, such as `docs.abc123.tunnel.anthropic.com`.
3. Add the CA to the tunnel with an Owner.
4. Check the server certificate, and continue only if it passes.
5. Delete the `setup` service from `docker-compose.yaml`.
6. From the deployment directory, copy the files:

```bash
sudo install -m 0600 -o 65532 -g 65532 /path/to/tls.crt /path/to/tls.key data/
```